"It runs fine in my terminal," a backend developer tells the support team. He tested his ticket-search server in Claude Code and Claude Desktop with no trouble, yet colleagues using Claude in Outlook see it marked "Connection failed".

Their company deploys the Claude for M365 add-ins through an LLM gateway, with his MCP server configured as a connector. Success in the other apps doesn't show that the server is ready for the add-in. Claude Desktop and Claude Code don't enforce CORS, the browser check on cross-origin requests, so a server that lacks CORS headers can work in both and still fail in the add-in.

His next step is to check the server against the add-in's CORS requirements for connectors. To see the actual error, a colleague can select the + button at the bottom of the chat pane and then Connectors.